Midway through a batch of invitations, a Claude Enterprise organization with a finite seat pool may use up its last free seat. From then on the Admin API answers 400 and buys nothing. Someone has to add seats in the organization's plan management before the remaining requests are sent again. Until that point, each invite took a seat from the lowest tier with one free, because `POST /v1/organizations/invites` offers no parameter for choosing a tier.